The `output-300k-2026-03-24` beta header raises the output limit of Claude Opus 5 to 300k tokens on the Message Batches API. This is a beta feature, and it depends on both conditions: the request goes through the Message Batches API, and it includes the header. On the synchronous Messages API, Claude Opus 5 (`claude-opus-5`) has a maximum output of 128K tokens.